**What does Prosper Global expect AI to change for humanitarian work as a whole, beyond one organization?**

The change Nayid Orozco pointed to concerns how the sector learns. Orozco, AI Solutions and Delivery Manager at the humanitarian organization Prosper Global, told Anthropic that the humanitarian sector consistently underutilizes the learning from its own work, and that AI can turn it into a sector that uses this learning consistently and efficiently. In Orozco's view, that shift feeds three things: better design, better implementation, and greater impact for people in the places where organizations like Prosper Global work. Orozco framed this as what AI can do for the sector, in answer to a question about where AI takes humanitarian work from here.